For balanced, readable captions that suit most content, QuickDesign's subtitle command uses Montserrat in bold white at size 65, outlined with a 2 px black stroke, highlighted in yellow, placed at the bottom, animated, and grouped 5 words to a line. That combination is the `default` preset of `quickdesign video subtitle`, applied whenever the `--style` flag is omitted. It is one of five presets; the other four are `tiktok`, `minimal`, `karaoke` and `reels-pop`.